**`starting_date` and rollup mode**

`starting_date` is a query parameter of List User Activity (`GET /v1/organizations/analytics/users`), a beta Claude API endpoint for Claude Enterprise organizations that requires a `read:analytics` key. It sets the inclusive start of a date range as a UTC date in YYYY-MM-DD format, no earlier than 2026-01-01. Supplying it turns on rollup mode, in which the response holds one row per entity aggregated over the whole range. A request uses either `date`, which selects a single day, or `starting_date`, never both.

```http
GET /v1/organizations/analytics/users?starting_date=2026-03-01
```